**We have Chat and Cowork unified turned on in Claude Enterprise. I assumed projects migrated from Claude Desktop on our cloud provider stay purely local. Is that right?**

Not entirely. When **Chat and Cowork unified** is on for a user, Claude Desktop also moves that user's local projects to their Claude account, migrated projects included. What moves is the project's details, such as its name, description, and instructions. The project's folders, files, and sessions stay on the computer. Claude Desktop can also move that user's scheduled tasks in the Claude tab that are on to run in the cloud, without asking first. It doesn't move any tasks if your organization has the HIPAA configuration applied.